**The `org:admin` scope and Claude API Service Accounts**

`org:admin` is the OAuth scope that the beta Service Accounts endpoints of the Claude API demand. A request to any path under `/v1/organizations/service_accounts` must carry an OAuth access token holding that scope. The rule has no exceptions among the eight endpoints: the read operations that get or list need it just as the create, update, archive, add-workspace and remove-workspace operations do. Admin API keys are not accepted on any of them.